A research administrator at a university hospital is reviewing a draft protocol for a federally supported trial and asks whether the institution itself needs anything on paper about passing along news of unexpected risks.

According to the NIH/FDA protocol template in Anthropic's clinical-trial-protocol skill, found in the anthropics/healthcare repository, it does when the research is human subjects research conducted or supported by the Department of Health and Human Services (DHHS). Section 8.4.2 cites 45 CFR 46.103(b)(5): such institutions must have written procedures for ensuring prompt reporting of any unanticipated problem involving risks to subjects or others.

The reports go to three kinds of recipient: the Institutional Review Board (IRB), appropriate institutional officials, and any supporting department or agency head. The skill's README warns that its generated protocols are preliminary and do not substitute for legal review.